**One-hour cache lifetime and automatic caching: Ruby version requirements**

A cache lifetime of one hour reached general availability for Ruby developers on 2025-08-13, when anthropic-sdk-ruby 1.7.0 shipped the 1 hour TTL for cache control. Automatic caching is the newer capability. The Anthropic Ruby SDK introduced it under the name top-level cache control in release 1.23.0, dated 2026-02-19, so versions 1.7.0 through 1.22.0 had the longer TTL without automatic caching.